Editing a memory safely while other writers are active takes two Python SDK calls on a Claude Managed Agents memory store, the public-beta text collection that persists across sessions. The first reads the memory and obtains its hash. The second writes the new text on the condition that the hash still matches, and fails with a `409` otherwise. That condition is the `content_sha256` precondition of `client.beta.memory_stores.memories.update`.

```python
mem = client.beta.memory_stores.memories.retrieve(memory_id, memory_store_id=store.id)
client.beta.memory_stores.memories.update(
    mem.id,
    memory_store_id=store.id,
    content=mem.content + "\nDates are ISO-8601.",
    precondition={"type": "content_sha256", "content_sha256": mem.content_sha256},
)
```